An agent proxy rule can disappear as a side effect of deleting something else, and the Claude Compliance API distinguishes two such cascades in its `ccr_agent_proxy_rule_deleted` activity. If the entire agent proxy profile was deleted, `deleted_with_profile` is true and `profile_id` identifies that profile. If a cascading DeleteAgentProxyCredential took the rule out because the rule referenced that credential through inject_credential, `cascade_trigger_credential_id` is set. Both markers are never set on the same activity. These records come from `GET /v1/compliance/activities`.